During an incident, people working in a thread often need to see the error and its stack trace alongside their discussion. Claude Tag can fetch that material from Sentry and post it into the incident thread once Sentry is connected. The ability depends on the channel: it is available wherever the Sentry connector is on. The feature to set up for this need is the Claude Tag Sentry connector.